A math tutoring app stores each student's full session and resends it every turn. Its developer wants to replay a saved session by hand and learn whether the model's earlier reasoning survives. On models with preserved thinking, such as Claude Fable 5.2 or Claude Sonnet 5.5, the Claude API checks that the conversation preceding each `thinking` block matches the one that produced it.

The measurement is an ordinary Messages API call with a beta header and a `block_binding` object:

```http
POST /v1/messages
anthropic-beta: thinking-binding-controls-2026-08-01

{"model": "<the target model>", "max_tokens": 4096,
 "thinking": {"type": "adaptive", "block_binding": {"prefix_mismatch_behavior": "drop_block"}},
 "system": ..., "tools": [...],
 "messages": [ ...the full history with thinking blocks replayed verbatim... ]}
```

The `messages` array holds the whole history, and its thinking blocks go back verbatim. Setting `drop_block` under the header turns enforcement on, so blocks that fail are removed and reported in the response.